**Grants or Programs: the Console route to the Verification Portal**

The Grants or Programs page, at https://platform.claude.com/settings/grants, holds the **Open Verification Portal** button. Two kinds of organization use it on the way to accepting the **Platform Zero Data Retention terms**. On Claude Platform on AWS, sign in to the Claude Console from AWS with the **Admin** role first. On Claude Models on Google Cloud (Anthropic managed), open the Claude Console from Google Cloud first.